Priya writes automated tests for an admin dashboard at an education startup. She needs a fake response for the case where removing a storage entry from the Claude organization works, and she wants her mock to match the real thing.

The dashboard calls Delete External Storage, the beta Claude API endpoint `DELETE /v1/organizations/external_storage/{external_storage_id}`. On success it returns HTTP 200 with a `BetaDeletedExternalStorage` object of three fields: `type`, which is always `"external_storage_deleted"`, plus `external_storage_id` and `id`. A real response looks like this:

```json
{
  "id": "estrg_01SDCCSbTxrXDpWc1phhtcfK",
  "external_storage_id": "estrg_01SDCCSbTxrXDpWc1phhtcfK",
  "type": "external_storage_deleted"
}
```

Her test can assert on `type` to confirm the deletion and on `external_storage_id` to confirm which storage was removed. The `id` field is deprecated and always holds the same value as `external_storage_id`, so new assertions should not rely on it.